The built-in SSH library in Claude Desktop changed how it handles MCP servers in v5.11492.0 (2026-11-12). For SSH sessions that use it, including those with `sshTransport` (beta) set to `builtin`, MCP servers from `claude_desktop_config.json` began to run under Claude Code on the host when the host is a Mac or Linux machine. This matched what already happened over OpenSSH. The servers follow the host's MCP rules and stop with the session.